Nine minutes is the most that load spreading can delay a cron-triggered run in the Claude Managed Agents beta. The delay, called jitter, scales with the schedule: up to 15% of the gap between runs, floored at 5 seconds and capped at 9 minutes. An hourly scheduled deployment can reach the full 9 minutes. Any process that consumes the agent's output must allow for this and must not set its deadline from the nominal times, which the deployment reports in `schedule.upcoming_runs_at`.